Claude Mythos 5.1 can be reached through six platforms:

1. Claude API
2. Amazon Bedrock
3. Amazon Bedrock (bedrock-runtime)
4. Claude Models on Google Cloud (Google managed)
5. Claude Models on Google Cloud (Anthropic managed)
6. Microsoft Foundry

Amazon and Google Cloud each account for two entries. The model is not open to every customer: only organizations verified through Anthropic's verification programs can use it.